`anthropic.claude-sonnet-5` is the Amazon Bedrock model ID for Claude Sonnet 5. It follows the Bedrock format for the Claude 4.6 generation and later, in which the minor version is optional:

```text
anthropic.claude-{name}-{major}[-{minor}]
```

Other IDs in this format are `anthropic.claude-sonnet-4-6`, `anthropic.claude-opus-4-7`, `anthropic.claude-opus-4-8` and `anthropic.claude-opus-5`. Claude Opus 4.6 departs from the pattern, because its Bedrock ID keeps a `-v1` suffix: `anthropic.claude-opus-4-6-v1`.